**When does it make sense to call the Claude API with plain cURL instead of an SDK?**

Two situations call for it. The first is when you specifically need raw HTTP requests. The second is when your project is written in a language that has no official SDK. In both cases you send a JSON body to the Messages API endpoint, `https://api.anthropic.com/v1/messages`, with three headers: `Content-Type: application/json`, `x-api-key` carrying your key, and `anthropic-version: 2026-10-21`. For a language without an SDK, a working cURL command doubles as a template: reproduce its URL, headers and body in whatever HTTP client the language offers.